**Reviewing a colleague's script, I see `"amount": "4000"` in a Claude Managed Agents session request. Did they really authorize four thousand dollars?**

They authorized $40.00. Inside a session budget, the `amount` under `max_list_cost` is counted in minor units, meaning cents, and it is written as an integer string rather than a JSON number or a decimal:

```json
"budget": {
  "type": "limit",
  "max_list_cost": { "amount": "4000", "currency": "USD" }
}
```

Divide by 100 to read it in dollars: `"4000"` is $40.00, `"2500"` is $25.00, and `"500"` is $5. The value is a hard cap on the session's list-priced spending, and USD is the only currency accepted. This applies to Managed Agents under the `managed-agents-2026-04-01` beta, both when creating a session and when changing its cap.